A ticket-resale monitor launches many agent sessions at the top of each hour, and some calls fail. Its retry loop fires again instantly whatever the failure was.

Claude Managed Agents endpoints (beta, header `managed-agents-2026-04-01`) report three distinct conditions that the loop should separate by HTTP status and the body's `error.type`:

- 429 `rate_limit_error` means too many requests. The rate limit headers give the retry timing.
- 529 `overloaded_error` means the service is temporarily overloaded. Retry with backoff, waiting between attempts.
- 500 `api_error` means an internal server error occurred.

On a 429 the monitor reads the rate limit headers and waits accordingly. Managed Agents endpoints have per-organization requests-per-minute limits, which is relevant to a burst on the hour. On a 529 it backs off before trying again. For a 500 worth reporting to Anthropic, it logs the `request_id` from the error body.